**Our sister company has its own Claude Enterprise organization. Can one script label its projects too?**

*Both companies use the same cost codes, so I planned to run every project ID through our Admin API key. A few IDs on my list belong to projects deleted last spring.*

Neither group will work. The Admin API project tag endpoints (in beta for eligible Claude Enterprise organizations) return a `404` error for a claude.ai project that belongs to another organization, and they return the same error for a deleted project. Both reading and setting project tags fail in those cases. A project tag is a label such as `cost_code` set to `CC-4410` that reports use to group usage and cost. Trim your list to your own organization's projects that still exist, and expect that some others can return `404` as well.